**I've been reading `max_tokens` from the Claude Models API and treating it as the context window. The number looks low. Am I using the right field?**

No, that field is the output limit. On a model object from the Claude Models API, `max_tokens` is the maximum number of output tokens, and the context window is reported separately as `max_input_tokens`. Both are integers. In the Anthropic Python SDK:

```python
m = client.models.retrieve("claude-opus-4-8")
m.max_input_tokens   # context window (int)
m.max_tokens         # max output tokens (int)
```

Claude Opus 4.8 shows the gap clearly: its `max_input_tokens` is 1000000 and its `max_tokens` is 128000. Switch your context window check to `max_input_tokens`, and keep `max_tokens` for questions about output length.